**Session-local configuration in Claude Managed Agents**

Claude Managed Agents separates the agent, a persisted and versioned object holding a model, system prompt, tools, MCP servers and skills, from the session, a stateful interaction that references an agent. A session can depart from its agent's configuration in two ways, and neither writes anything back to the agent.

The first happens at creation. Passing the `agent_with_overrides` form as the `agent` argument replaces chosen fields for that one session. The stored agent resource is untouched, and no new agent version comes into existence. The create response shows both sides of the arrangement: its `agent` object describes the configuration after the overrides were applied, but the `id` and `version` inside it are those of the base agent. That pair is what lets a developer follow a session back to the agent it started from.

The second happens on an existing session. `sessions.update()` can change `agent.tools` and `agent.mcp_servers`. Such an update has the same local scope: the agent gains no version, and the edit does not propagate back to the agent object.

The two paths cover different fields. Of all the agent-configuration fields, `tools` and `mcp_servers` are the only ones that remain changeable once the session exists. A session that needs a `model`, `system` or `skills` value different from its agent's must receive it through `agent_with_overrides` when it is created.

Multiagent sessions narrow the reach of creation-time overrides. They affect the coordinator and its `{type: "self"}` copies. An agent listed in the roster by ID keeps running with the configuration it was created with, whatever the session overrides.